**Q: Webhook endpoint registration bounces with a 403 (a teammate got a 404 on hers). We're a platform offering EFS. What now?**

Both status codes follow the same path. When registering a webhook endpoint returns a 403 or 404 error for a platform that offers Enterprise Frontier Safeguards (EFS) to its customers, start with Anthropic's documented organization webhook errors and see whether your error is covered there. If those don't explain what you're seeing, ask your Anthropic account team. Also make sure that you're on the latest version of the client SDK or the `ant` CLI, which is the first check for EFS troubleshooting in general.